**Installing versus reading the Anthropic PHP SDK**

Adding Claude API support to a PHP project and browsing the library's code lead to two different places, with vendor names that are spelled differently. For installation with Composer, the Anthropic PHP SDK is on Packagist at https://packagist.org/packages/anthropic-ai/sdk, under the name `anthropic-ai/sdk`. For the code itself, go to https://github.com/anthropics/anthropic-sdk-php, the GitHub repository `anthropics/anthropic-sdk-php`.